Agencies and in-house marketing teams are the intended users of a paid media plugin that says it manages multiple accounts and multiple marketplaces. It also lets a user change from one brand to another during a conversation and produces client reporting covering an entire book of clients. These points come from the Claude marketplace listing for the Adspirer Ads & Performance Marketing Agent.